A developer adding Claude Enterprise as a data source to an eDiscovery search product needs to tell customers what access to grant. The product indexes conversations and attachments and never removes anything.

One scope covers it. The customer's primary owner or organization owner creates a Compliance Access Key in claude.ai for the Compliance API and selects `read:compliance_user_data`, which reads chats and files. Because the product does not delete, `delete:compliance_user_data` stays unselected.

Read-only access is still wide. A key with `read:compliance_user_data` can read every chat, file, project and session transcript in every organization that it covers, including content the primary owner has not seen. The setup instructions should tell customers to handle the `sk-ant-api01-...` secret like a production database credential: in a secrets manager, never in source control or SIEM forwarder configuration.